**Where the two identifiers go**

Marisol maintains scripts for a freight company. A stored login for the carrier's tracking service needs a small edit, and her first draft stuffs every identifier into the request body. She isn't sure which address to call.

The login is a Claude Tag Bundle credential: a secret that a Bundle holds for an outside service, which Claude Tag adds to the requests a session sends there. The Claude API changes it through the beta Update Bundle Credential endpoint:

```
POST https://api.anthropic.com/v1/organizations/claude_tag/bundles/$BUNDLE_ID/credentials/$CREDENTIAL_ID
```

Both identifiers belong in the URL path. The Bundle's identifier starts with `capp_`, and the credential's starts with `apc_`. The JSON body carries the fields to change, chosen from `allowed_hosts`, `auth`, `display_name` and `path_prefixes`. The credential keeps its identifier after the update, and if any field is refused, none is stored.